Subagents in auto mode were improved in Claude Code 2.1.285. A subagent's run ends as soon as it hands its report back to its caller. Before this improvement, the subagent could take extra turns after reporting, and those turns reached no one.